**Export data** is a page in claude.ai personal settings, found at **Settings > Privacy > Export data**. Clicking **Export** there produces the export file that the import wizard in Claude Desktop on third-party (3P) can read to bring in claude.ai chats and projects. If **Export data** doesn't appear, a workspace owner needs to enable member data export, which is off by default on Team and Enterprise workspaces and can't be turned on in a HIPAA-ready organization.